**Middleware in the Anthropic Ruby SDK**

Middleware in the `anthropic` gem runs once per attempt, inside the retry loop. It receives an immutable `APIRequest`, and it receives an `APIResponse` for every status, error statuses included. To opt a failure into retries, middleware uses `Errors::RetryableError`. These points come from the transport guidance for contributors in CLAUDE.md of anthropics/anthropic-sdk-ruby.